**Getting a 400 on Claude Sonnet 5.5 when I combine thinking type `"between_tools"` with `block_binding`. Is it a bug?**

That 400 is expected. On Claude Sonnet 5.5, the thinking type `"between_tools"` takes the place of `"disabled"`, and it does not accept `block_binding`. A Claude API request that sends both is rejected. The practical consequence concerns preserved thinking, where `thinking` blocks from earlier turns are replayed and checked against the history before them. The `drop_block` mode, which drops blocks that fail that check, is unavailable while Claude Sonnet 5.5 runs with `"between_tools"`. Remove `block_binding` from requests that use this thinking type.